A first message that begins "HOW THIS STEP IS RUN HERE" tells an agent it is a helper sub-agent, which follows that message and skips the remaining project instructions. Otherwise, Claude in that project is told to pass every helper step from the workflow script to a sub-agent, to have sub-agents use absolute paths only, to stop only processes it started by PID (process ID) and never with `pkill -f` or `killall`, and to go through the phases without asking questions. Users paste these rules into a Claude Science project's custom instructions, as the README for Anthropic's Clinical Trial Forecast skill directs.